Cache reads, as a share of prompt tokens, show how much of each prompt came from the prompt cache. In Anthropic's long triage-agent test on Claude Sonnet 5 with the 5-minute cache, the share depended on when two cache-breaking changes (an effort switch and one added tool) were made. It was 91% with no changes and also 91% with the changes on the first request after the first compaction, the step that summarizes the context. Mid-session changes gave 85%, and changes on the request that triggered the compaction gave 86%.